Legora aOS™ is described in Legora's Claude Marketplace listing as "the agentic operating system for legal work." According to that listing, it is used to run entire matters end-to-end, and its reach is given along three lines: across jurisdictions, across languages, and across every stage of legal work. Legora is a legal work platform powered by Claude.